**When Zapier, and when not?**

The build-connector skill in Anthropic's Small Business plugin picks a Zapier connection when the Claude connector directory has nothing for the tool and the tool is one of Zapier's 8,000+ apps. The mechanics are in the skill's `use-zapier.md` file.

It rates Zapier good for trigger-style needs, such as "when a work order is created, do X," since Zapier handles the trigger and the plumbing. It rates Zapier poor for bulk historical pulls or anything high-volume. The cause is billing: Zapier charges per task, and in the skill's words "the arithmetic gets bad quickly."